Viktor runs his company's LLM gateway, and developers point Claude Code at it with `ANTHROPIC_BASE_URL`. After they updated Claude Code, he began seeing request fields in the gateway logs that weren't there before.

They come from tool search, which defers tools from MCP (Model Context Protocol) servers and loads them on demand. Behind a gateway, Claude Code keeps tool search on by default, so requests include `defer_loading` tool fields and `tool_reference` blocks. Claude Code expects the gateway to forward both, along with the `anthropic-beta` header, so Viktor should configure his gateway to pass all three through.

The version history explains the timing. Before v2.1.304, tool search was off behind a gateway unless `ENABLE_TOOL_SEARCH` was set to `true`, `auto`, or `auto:N`. Developers who had left the variable unset had tool search off until they moved to v2.1.304 or later.